**Questions and answers: changing `effort` under Claude API prompt caching**

*Does changing `effort` at the top level of a request affect the cache?*

Yes. The Claude API caches prompts in three tiers (tools, system and messages), and an `effort` or `thinking` change invalidates the messages tier every time. Whether tools and system survive is model-specific: they are lost on models that render the thinking configuration ahead of them. Keeping these settings fixed for each route avoids the problem.

*Can effort change during a conversation while the cached prefix survives?*

On certain models it can. Leave the top-level request alone and add a system message to `messages[]` after the cached content, with `...` standing for the new value:

```
{"role": "system", "content": [], "output_config": {"effort": ...}}
```

The form requires the beta `mid-conversation-output-config-2026-07-01`.

*Which models accept it?*

- Fable: Claude Fable 5.2 and Claude Fable 5.1
- Mythos: Claude Mythos 5.2 and Claude Mythos 5.1
- Opus: Claude Opus 5.6, Claude Opus 5.5 and Claude Opus 5
- Sonnet: Claude Sonnet 5.6 and Claude Sonnet 5.5
- Haiku: Claude Haiku 5.5, with thinking on only

*Does the same technique cover other changes?*

Tool-definition changes and system-prompt changes each have a comparable form that moves the change into a system message after the cached prefix.

*If a model supports one of the three, does it support the rest?*

Not necessarily, because each is gated independently. Claude Opus 4.8 accepts mid-conversation system messages with no beta header and supports mid-conversation tool changes behind a beta, yet it is absent from the `effort` list above.